**Q: In VS Code, Claude Code is holding a message that came from another session. What are my options? Also, what do I do when the gateway rejects my session?**

For held messages from other sessions, Claude Code 2.1.333 added three buttons in VS Code: Deny, Deliver and Always deliver. The preceding release, 2.1.332, had added "Always deliver" to the prompt for held messages from other sessions.

For the gateway problem, 2.1.333 added a Sign in link to the error shown when the Claude apps gateway no longer accepts your session. When that error appears in VS Code, you can follow the link directly from the error itself.